An operations director at a design studio once switched off a supplier's model-training setting and now wonders whether the choice lasts past the next contract year. She also wants to know who owns what the tool produces.

Three of the AI/ML training rights questions in the cold-start interview of the commercial-legal plugin, from Anthropic's claude-for-legal repository, cover this ground. The interview records a team's contract positions in its practice profile.

- **Opt-out scope and durability:** require an opt-out that covers all AI uses and survives renewals and terms-of-service updates, accept any opt-out, or don't require one.
- **Output ownership:** require that the customer owns outputs, accept vendor retention of outputs as training examples, or don't care.
- **Downstream regulatory chain:** require the vendor to surface EU AI Act, FTC §5 and state AI law exposure, or don't require it.

Her team picks one position per dimension.